**How Claude acts in an app without seeing your password**

Claude can work inside an external application for you while your real password stays unseen by it. When you add a custom connector to a remote Model Context Protocol (MCP) server, you usually sign in to the application and approve particular permissions, which Claude then acts under. Not every connector works this way, since a fixed credential such as an API key can replace or accompany this step. The typical sign-in process is OAuth authentication.